**Deleting a Claude Tag routine**

A routine in Claude Tag is a scheduled or run-once task set up in a Slack channel or direct message. Deleting a routine removes it together with the sessions it ran. An Owner can delete a channel's routine from the **Scheduled work** tab, or someone can ask Claude to delete a routine in the channel or direct message where it was set up. Pausing a routine on the tab, or disabling it from the channel, keeps it on record.